**A preflight token count and the real call can fail the same way**

When both a token counting request and the request it was sizing come back as a 400 `invalid_request_error`, check whether they force a tool call. Certain Claude models don't support forced tool use, and the Claude API applies that restriction on the token counting endpoint too. The telltale text is `tool_choice: type "tool" and "any" are not supported for this model.` Changing `tool_choice` from `any` or `tool` to `auto` (the default) or `none` gives a value those models accept.